**Q: Our platform team is split between attaching `AnthropicFullAccess` and writing our own policy for Enterprise Frontier Safeguards setup. What do we take on if we write our own?**

With Enterprise Frontier Safeguards (EFS, in beta) on Claude Platform on AWS, the IAM principal that you sign in with needs permission to set up storage, and it needs two AWS STS actions: `sts:GetWebIdentityToken` and `sts:TagGetWebIdentityToken`. The `AnthropicFullAccess` policy already includes the storage permission and both STS actions.

A policy of your own has to grant all three explicitly. The storage permission comes from allowing the `aws-external-anthropic` setup actions, such as `RegisterAccountExternalStorage`, on `Resource: "*"`. The two STS actions have to be granted in addition to those.